**I'm building an app where Claude reads webpages with the web fetch tool and users see the answer. Do I have to show where the information came from? Some screens also mix Claude's text with our own copy.**

It depends on how the output reaches the user. Where you show Claude API output directly to end users, include citations to the original source.

Where you change the output before display, for example by reprocessing it or blending it with your own material as on those mixed screens, consult your legal team and display citations as appropriate based on that consultation.

Web fetch citations are off by default, so add `"citations": {"enabled": true}` to the tool definition to receive them in the response.